**When a confirmation always comes back negative inside an MCP App**

Imagine an editor embedded in an MCP App view in Claude that asks the browser to confirm before deleting a draft:

```js
if (confirm("Delete this draft?")) {
  // never runs in the embedded site
}
```

The delete branch never runs, because `confirm()` returns `false` in the sandbox that an embedded website inherits from the view. Messages, text prompts and printing do nothing there either, so `alert()`, `prompt()` and `print()` can't be used. Replace browser dialogs with ones built into the page. Also expect that clicking a link to a file starts no download.